"Executes automatically" means something special when the tool lives in your own application. Claude Managed Agents does not run that code, so under the `always_allow` permission policy it passes the call to your application with the mark `allow`. Acting on that mark, or on any other policy outcome, is your application's responsibility. Tools of this kind are custom tools, and they fall under the same permission policies that govern the built-in agent toolset and MCP toolsets.